Turning a saved Claude API run into one number for parallel tool use takes three steps in Python: keep the responses that called a tool, add up their calls, and divide, falling back to `0.0` for an empty list so no division by zero occurs.

```python
messages = []  # Message objects returned by client.messages.create across your run

tool_call_messages = [
    msg for msg in messages if any(block.type == "tool_use" for block in msg.content)
]
total_tool_calls = sum(
    len([block for block in msg.content if block.type == "tool_use"])
    for msg in tool_call_messages
)
avg_tools_per_message = (
    total_tool_calls / len(tool_call_messages) if tool_call_messages else 0.0
)
```

The final variable, `avg_tools_per_message`, should exceed 1.0 when parallel calls work.